**Q: My team understands our numbers fine, but getting the data into shape takes forever. If I use Prophecy DataGPT in Claude, do I still have to clean and join everything in another tool first?**

According to Prophecy, no. That preparation is the job its DataGPT plugin for Claude is built to take on. Prophecy says the slow part of answering a business question is the data work behind it: pulling, cleaning and joining messy data across systems. DataGPT, by Prophecy's account, handles that work end to end, starting from raw data and ending with finished analysis and reports, and the user does not have to leave the Claude conversation along the way.